**We're new to chaos engineering and have no idea what to test first. A colleague said Steadybit can propose experiments for a specific service. True?**

Your colleague is right, going by the Steadybit connector's listing in the Claude marketplace. The listing says that "Steadybit's AI can suggest experiments tailored to a service and its weak points." The suggestions are attributed to Steadybit's own AI, and they are fitted to a particular service and the places where it is weak. This sits alongside the connector's other ways of getting an experiment: Claude can read existing designs, draft one from a plain-language description, or create one from your templates.